Three weeks into her job as a regional sales manager, a new hire needs to know how many active accounts her territory has. She has no idea which database holds the answer or what the company counts as "active." The Jedify plugin in the Claude marketplace is presented as a fit for someone in her position. Jedify links an organization's metrics, entities, business rules, terminology and source systems into what it calls a Context Graph. Its listing says this graph lets AI agents "reason, answer, and act with the right business meaning, without users needing to know where the underlying data lives." By the listing's account, then, the manager would not have to locate the right system first, and the agent would work with the organization's own meaning of her terms.